**Which tool results go first?**

The oldest ones go first. When clearing kicks in on a Claude API conversation, the API follows chronological order, beginning with the earliest tool results, and the developer does not have to pick them by hand. Each one that is taken out is swapped for a placeholder stating to Claude that the content was removed. This automatic oldest-first behavior is how the tool result clearing strategy of beta context editing, `clear_tool_uses_20250919`, operates.